**What each thinking mismatch prints**

Send `thinking: {"type": "adaptive"}` to an extended-thinking-only model (Claude 4.5 and earlier), and the Claude API answers with a 400 whose message is `adaptive thinking is not supported on this model`. Make the opposite mistake, requesting extended thinking through `thinking: {"type": "enabled"}` on Claude 4.7 or later, and the 400 carries a longer message that points to the replacement settings: `"thinking.type.enabled" is not supported for this model. Use "thinking.type.adaptive" and "output_config.effort" to control thinking behavior.` The error type in either case is `invalid_request_error`.